**Q: Dropping a trademark. How does the claude-for-legal portfolio skill record it?**

Use the status change sub-mode of `/ip-legal:portfolio --update` in the ip-legal plugin of Anthropic's claude-for-legal repository. The skill's own example request is "Mark TM-US-004 as abandoned." For a change like that, the skill tells Claude to do three things in the portfolio register, the `portfolio.yaml` file that lists assets and their deadlines: update the asset's `status`, clear its `next_deadlines`, and note the date on which it was abandoned. This only changes the register, because the skill does not file anything with an office.